**How an idle, unarchived session looks in a Bedrock listing**

The sample session in Anthropic's example of listing Claude Managed Agents sessions on Amazon Bedrock (beta) has not been archived, which appears as `null` in `archived_at`. It was also created without a session ARN (the ARN of the session itself, not of an IAM role), so `resource_arn` is `null` too. Its current state, `"idle"`, is found in `status`. The moments of creation and last update are date-time strings, both `"2026-03-15T10:00:00Z"`, held in `created_at` and `updated_at`. All of these fields belong to an item of the List Sessions (Amazon Bedrock) response.